**Webhooks or polling: is one of them simply the better choice?**

Neither wins in every case. Anthropic's article "How to integrate APIs seamlessly" (October 27, 2025) says that the choice depends on three factors: your latency requirements, your data volume and your infrastructure constraints. With webhooks the API provider sends updates to your system, while with polling your system asks the API for updates repeatedly. The article notes that webhooks provide immediate updates, whereas polling introduces latency and increases API calls but is simpler to implement. Weigh those properties against how fast you need updates, how much data you move and what your infrastructure supports.